**The group member DELETE endpoint (Claude Enterprise Admin API)**

`DELETE /v1/organizations/rbac_groups/{rbac_group_id}/members/{user_id}` removes one member from one group in a Claude Enterprise (claude.ai) organization. The path carries two identifiers, the group's and the user's:

```
DELETE /v1/organizations/rbac_groups/{rbac_group_id}/members/{user_id}
```

As a group `DELETE` endpoint, it needs an Enterprise Admin API key with the `write:rbac_groups` scope. It is not the tool for `scim` groups, which are groups provisioned by your identity provider. Membership changes for those groups are made in the identity provider instead.